"Which of these numbers did we set ourselves?" asks the platform lead at a bicycle-rental app, looking at a Claude workspace's list of caps. She wants to highlight hand-set values before a cleanup.

Each limit returned by the workspace list endpoint of the Rate Limits API (Admin API credentials required) carries a `source` field that answers the question. `{"type": "workspace"}` marks an override stored on the workspace. `{"type": "organization"}` marks a value inherited from the organization, and in that case `value` is equal to `org_limit`, the organization-level figure. Inherited values appear when the request passes `include_inherited=true`.

```json
{
  "type": "output_tokens_per_minute",
  "value": 800000,
  "org_limit": 800000,
  "source": { "type": "organization" }
}
```

This limit is inherited, so it stays off her highlight list. Only items whose `source.type` is `workspace` were set on the workspace.